**Q: Before Medallion brought in Claude Tag, where did its engineers get answers on payer rules?**

From a small group of in-house healthcare domain experts. Medallion automates provider credentialing, licensing, and payer enrollment, and much of that work rests on undocumented rules that engineers must understand before building a process into the product. Historically, the answers lived with those few experts. Anthropic's September 14, 2026 article "How healthcare organizations use Claude Tag" calls that arrangement an ongoing human bottleneck for core product development decisions. Claude Tag, the beta product that puts Claude in Slack as a teammate, now sits in that loop and responds to engineers' payer-rules questions.